A negative overdue figure for accounts payable (AP) in QuickBooks can come from the way the summary is built: vendor credits are netted into the aging buckets. Anthropic's Small Business plugin names this behavior of the AP aging summary as one reason QuickBooks summary fields cannot be trusted. The warning sits in the cash-flow-snapshot skill, which has Claude read `../../shared/quickbooks-report-traps.md` before quoting a summary total.